# Troubleshooting: a banner appears after uploading a skill or plugin

**Applies to:** Enterprise plans with skill and plugin scanning turned on, in Claude, Claude Cowork, and Enterprise plugin marketplaces. The feature checks third-party skills and plugins for malicious content on upload or edit.

## A caution banner asks for acknowledgment

This is a warn result. Claude was unable to verify the item fully, and it may be risky depending on where it came from. You can still use it once you acknowledge the banner. Read through it carefully first, and go ahead only if you trust its origin.

## The skill is blocked

This is a fail result, which means the scan detected malicious content. Nobody can use the item unless a person with the right permission in your organization allows it. The banner states the specific reason for the flag. Having uploaded the skill does not let you override the block, unless you are an Owner or Primary Owner or hold a role with the **Libraries** permission set to "Can manage."

## The block looks like a mistake

Edit the skill so that it addresses what the banner flagged, then upload it again.

## A second upload was blocked immediately

The skill was probably unchanged. Scan results are cached, so an identical skill receives the same result almost instantly. A fresh scan runs in the background and usually needs about one to two minutes.

## No message appeared

A pass result shows nothing extra, and the item installs normally.